# Comparison: five direct lookups or one batch script

Both approaches below answer the same question on the Claude API: which of five regions has the highest revenue? They differ in what passes through the model.

| | Traditional tool use | Programmatic tool calling with a loop |
|---|---|---|
| Who calls the tool | Claude, directly | Code that Claude wrote, in a code execution container |
| Model round trips | N, one per region | 1 |
| Where rows are processed | In the model's context | In code, before returning to Claude |
| What Claude reads | Raw data | The aggregated conclusion, which saves tokens |

Programmatic tool calling requires the code execution tool at `code_execution_20260120` or later, a supported model such as `claude-opus-5-6` or `claude-sonnet-4-6`, and `"allowed_callers": ["code_execution_20260120"]` on the tool. The core of the batch pattern is a Python loop that awaits the tool for each item and keeps a sum:

```python
results = {}
for region in regions:
    rows = json.loads(await query_database({"sql": f"<sql for {region}>"}))
    results[region] = sum(row["revenue"] for row in rows)

top_region = max(results.items(), key=lambda item: item[1])
print(f"Top region: {top_region[0]} with ${top_region[1]:,} in revenue")
```

The printed line appears when the code execution completes. The final response opens with a `code_execution_tool_result` block, whose `content` is a `code_execution_result` with four fields: `stdout`, `stderr`, `return_code` and `content`. Claude's `text` answer follows, and the turn closes with `stop_reason: "end_turn"`. The figures here are illustrative:

```json
{
  "content": [
    {
      "type": "code_execution_tool_result",
      "tool_use_id": "srvtoolu_abc123",
      "content": {
        "type": "code_execution_result",
        "stdout": "Top region: West with $91,000 in revenue",
        "stderr": "",
        "return_code": 0,
        "content": []
      }
    },
    { "type": "text", "text": "West had the highest revenue, at $91,000." }
  ],
  "stop_reason": "end_turn"
}
```